Finding out which model, system prompt, tools, skills and MCP servers a subagent runs with in Claude Managed Agents (beta) only requires retrieving its thread. An ordinary thread carries a resolved snapshot of the agent's config: `id`, `name`, `model`, `system`, `tools`, `skills`, `mcp_servers` and `version`. Don't expect those fields on an advisor thread, where the value is only `{"type": "advisor", "model": ...}`, and expect no `id` or `version` for an agent that a workflow or the coordinator defined. In each case the data sits in the `agent` field of the `SessionThread`.